**Prerequisites for the OneSignal plugin in Claude Code?**

Four things are needed. You need a OneSignal account, and a free one is enough. You need your App ID. You need a REST API key, which must be set as an environment variable. Finally, you need Python 3.7 or newer. With those in place, you install the OneSignal plugin and describe what you want, such as "Set up OneSignal in this app". One further step comes later: the first time Claude uses the bundled OneSignal MCP server, which lets it look up users, check delivery stats and send test messages, you sign in once through your browser.